"Encryption key broken: fix it" is the entire troubleshooting entry for a ferry-timetable chatbot. A new developer, paged at dawn because Claude requests are failing, finds it useless and rewrites it as two cases.

The chatbot's Claude Platform workspace uses a customer-managed key (CMEK), which the operator keeps in its own key management service and Anthropic uses for encryption; access is via Enterprise Frontier Safeguards (beta) or Enterprise Data Controls. The cause decides the fix:

- **The key was revoked or disabled.** Re-enable the key, or restore Anthropic's access to it. Anthropic usually sends an email about this event. A deleted key can't be brought back.
- **The key management service can't be reached.** Restore access to the service. No one is notified, but the Messages API returns a 503 error with the code `cmek_key_unreachable`.

Failures may trail either cause by up to an hour.